**Choosing which version of an Artifact to download**

An Artifact can have several versions, and Anthropic's Compliance API downloads them one at a time. To pick one, read the Artifact's `versions` list and copy the identifier of the wanted version. That identifier is opaque, so it is taken from the list as given. It belongs at the end of the path `/v1/compliance/apps/code/artifacts/{artifact_id}/versions/{version_id}`, in the string parameter named `version_id` of Download Code Artifact Version Content. Because publishing new versions drops older ones, an identifier for a version no longer kept produces a `404`.